The key that powers a pet-care app's Claude chat works fine for answering questions about puppy feeding, yet it gets nowhere when the developer reuses it to read the company's throughput ceilings. It is a workspace key.

The Rate Limits API endpoints are part of the Admin API, and keys scoped to a single workspace, workspace keys included, don't work with them. Three kinds of credential do:

- a Console Admin API key
- an access token with the `org:admin` scope
- a personal or service account key scoped to the organization

The third kind carries the permissions of the user or service account that it belongs to, so what it can do depends on that account. If the developer picks a Console Admin API key, it goes in the `ANTHROPIC_API_KEY` environment variable of the script, where the SDK's default client and the CLI read it.